**Shortened URLs, missing thinking, and placeholders in a flagged message**

A reviewer opens a Safety Case's flagged message and sees a link reduced to its host, no thinking blocks, and a placeholder where a document was. These are expected changes in the Safety Cases API (beta): Anthropic trims some URLs, strips thinking blocks, redacts MCP server tokens, and can swap an image or a document for resized images or a placeholder. A `null` reply means that no response was stored. This edited `request` and `response` pair is found in `details.content`.